**Q: We never enabled Cowork. I figure we have to turn on Cowork and Cowork in the cloud first before the merged experience will work. Correct?**

That step isn't needed. The unified Claude experience for Claude Enterprise, controlled by the Chat and Cowork unified setting, has two prerequisites, and Cowork isn't one of them. These two must be on:

- Chat
- Cloud code execution and file creation

Cowork and Cowork in the cloud don't need to be on, so you can leave both as they are. With the two required capabilities enabled, an Owner or Primary Owner can turn on Chat and Cowork unified in Organization settings > Capabilities.